**Which marketplace validation failures are worth retrying?**

*Our nightly plugin marketplace check sometimes fails, then passes on the next run with no changes. How do I tell a blip from a real problem?*

Look at the report code. In the Claude Enterprise Plugins API, these marketplace validation codes signal transient conditions, so an identical request might succeed later:

* `marketplace_host_rate_limited`
* `marketplace_host_server_error`
* `marketplace_host_timeout`
* `marketplace_host_unreachable`
* `marketplace_repo_access_denied`
* `marketplace_sync_transient_fetch_budget_exhausted`
* `marketplace_validate_network_error`
* `marketplace_validate_deadline_exceeded`

The last one is usually transient, but not always. It appears in `manifest_error_code` when validation didn't finish within 120 seconds. These codes arrive inside the report and not as HTTP errors, so your retry logic has to read the response body. Space out the retries, because an organization gets 10 validations a minute across both validation endpoints.